When a Claude Tag setting's value comes from the organization's Slack defaults or from the built-in default, the object describing its origin carries no ID field. Other origins carry one, and it's never `null`. A value from a workspace, for example, is described like this:

```json
{"type": "slack_workspace", "slack_workspace_id": "slws_011CZkZnWa7xPc3uJfZe5LgT"}
```

The Claude Tag API, available in beta to Claude Enterprise organizations, calls these objects sources. The two types without an ID are `slack_default` for Slack defaults and `default` for the built-in value.